Creating, reading, changing and listing external storage for an organization map onto two paths in the Anthropic API. `/v1/organizations/external_storage` takes a POST to create and a GET to list, and `/v1/organizations/external_storage/{external_storage_id}` takes a GET to read and a POST to update. Rust programs reach them with the Anthropic Rust SDK's beta resource `client.beta().organization().external_storage()`, whose methods return the following when awaited.

```text
create(ExternalStorageCreateParams)      -> BetaExternalStorage
retrieve(ExternalStorageRetrieveParams)  -> BetaExternalStorage
update(ExternalStorageUpdateParams)      -> BetaExternalStorage
list(ExternalStorageListParams)          -> Page<BetaExternalStorage>
```